**Q: An engineer left us for a competitor. If I run the infringement-triage skill from the ip-legal plugin on this, what will it look at about how we protected the information?**

In trade secret mode, the infringement-triage skill in Anthropic's claude-for-legal repository tells Claude to review five kinds of secrecy measures. The first is NDAs with employees, contractors and counterparties, including their scope and whether they were signed and enforced. Next come access controls, then marking of confidential material. The fourth is exit interviews and the return of materials when someone is terminated, and the last is trade-secret policy and training. Claude flags which of these are in place and which are missing, and the results form the "measures" flag group in the triage.